**Separate sessions for concurrent Claude Code channel streams**

Separate Claude Code sessions are the way to process independent channel event streams at the same time. A channel is an MCP server that pushes outside events, such as webhooks, alerts or chat messages, into a session; channels are in research preview. One session puts incoming events in a queue and works through them in order, so concurrency comes from running more than one session.